`design-space-explore` is a skill in the Claude for Manufacturing plugin that generates batches of CAD variants in Autodesk Fusion by changing parameters on an engineer's existing model. It does not belong to any of the plugin's named chains of skills. Its output still has a fixed destination: it feeds the `trade-study-report` skill directly, acting as producer while `trade-study-report` acts as consumer. The skill's documentation compares this to the pairing in Chain 4, where `breakdown-diagnosis` produces what `daily-production-report` consumes.